**A "shrink this chat" button returns 400**

A podcast-production assistant on the Claude Messages API transcribes episodes through async tools. Its developer adds a button that condenses a long conversation by setting the `compaction` parameter. The request returns a 400 error, although every transcription finished long ago.

That parameter is compaction on demand, which isn't available with async tools. Whenever `messages` holds a running result (sent while a call is in progress) or a late result (delivered afterward), a request that sets `compaction` gets a 400 error. Waiting for all calls to end doesn't lift the restriction.

Compaction at a token threshold is the supported alternative. It uses the `compact_20260112` edit, which is distinct from the `compaction` parameter. When switching, the developer must keep the messages before a `compaction` block if an async call was still running at that block.